**I found a `.credentials.json.sealed` folder in Claude Code's config directory on my Mac. What's in it?**

That folder holds an encrypted file with the tokens from an in-app Google, Workforce Identity, or Entra ID sign-in, which Claude Code uses with your organization's Enterprise Admin Console connection. Claude Code keeps these in-app sign-ins in its credential store, but on macOS the store holds only the key for the encrypted file. Claude Code deletes the file after 30 days without use.

For in-app Workforce Identity sign-in, Claude Code stores the Google Cloud access token, plus your identity provider's refresh token if the provider returns one. It doesn't store the identity provider's ID token.